Folder instructions are a Claude Cowork feature that adds project-specific context when you select a local folder on desktop. They differ from Global instructions, which are standing instructions applied to every Cowork session. Folder instructions are not edited only by you: Claude can also update them on its own during a session. Local file access in Cowork requires the Claude Desktop app for macOS or Windows to be open and connected.